**I'm writing two Claude skills: one is just style rules, the other needs sample documents to refer to. Which Anthropic examples should I model them on?**

Both patterns are in Anthropic's skills repository at github.com/anthropics/skills.

For the style rules, look at `brand-guidelines`. It consists of one `SKILL.md` file, with no scripts and no reference files, which makes it a good model for any instructions-only skill, such as a style or formatting rule.

For the one with samples, study `internal-comms`. Alongside its instructions it has an `examples/` folder of sample documents, and its `SKILL.md` tells Claude to consult them. In either case, keep the example's folder layout and frontmatter and write your own instructions in place of the originals.